**Where the inline `` !`<command>` `` form is recognized**

The inline `` !`<command>` `` form, which runs a shell command in a Claude Code skill and replaces itself with the output, is recognized in two positions only: with `!` at the start of a line, or with `!` immediately after whitespace. When any other character comes right before `!`, the placeholder remains literal text and the command does not run.

```markdown
- PR diff: !`gh pr diff`
KEY=!`cmd`
```

The first line runs its command because a space precedes `!`. The second is left untouched because `=` precedes it.